**Rollback, validation and logging in the "User and Meeting Creation Chain" guide**

The "User and Meeting Creation Chain" guide, in the Zoom plugin of the anthropics/knowledge-work-plugins repository, includes these three items among its best practices for creating a Zoom user and then a meeting:

- **Implement rollback logic**, which cleans up if later steps fail.
- **Validate input early**, for example by checking the email format before API calls.
- **Log all operations**, which aids debugging and audit.